Marta runs the cloud platform for a logistics company that uses Claude on Google Cloud's Agent Platform. She set her own Cloud Storage buckets for several regions and tracks which ones are working in a spreadsheet that keeps going stale.

The Claude API reports this directly through Get Google-Managed Project Data Controls, `GET /v1/organizations/providers/google/projects/{project_number}/data_controls`. The endpoint is in beta, needs the `anthropic-beta` value `google-managed-data-controls-2026-09-01`, and works only for a project her organization has proved it owns.

When the `storage` control (customer-owned storage) has `type` `enabled`, its `status` map gives one entry per region, keyed by region code such as `us` or `eu`. Each entry's `type` is `not_configured`, `pending`, `active`, `failed` or `suspended`. A region her organization is not offered may have no entry, and Anthropic may add regions, so her script should loop over the keys it receives.